`otlpResourceAttributes` is an MDM key of type `object` that holds OpenTelemetry resource attributes for Claude Desktop. It was the one configuration key added in Claude Desktop v1.5354.0, released on 2026-04-29. The MDM name is for plist or registry deployment. The equivalent JSON, used in local-file or bootstrap remote configuration, nests the value under `otlp`:

```json
{
  "otlp": {
    "resourceAttributes": "<object>"
  }
}
```